**Overtriggering on tools and skills**

Overtriggering is a model using a tool or skill more often than it should; undertriggering is the reverse. Claude Opus 4.5 and Claude Opus 4.6 might overtrigger on prompts that were designed to reduce undertriggering, because both respond to the system prompt more strongly than previous models. Softening aggressive language fixes it. An instruction like this:

```text
CRITICAL: You MUST use this tool when...
```

can become ordinary wording:

```text
Use this tool when...
```